The inner loop of Description and Discernment, as taught in the Claude Academy course "AI Fluency for Creative Work", has two parts. First, you articulate three things about your creative practice: what you do, how you do it, and how you work. Second, you use that articulation to create explicit standards to evaluate work against. The order matters, because the articulation is the material from which the standards are made.